**The memory tool and context editing (beta) on Claude Opus 5.6**

The memory tool is one way for an agent to save tool results before context editing, a beta feature, clears them. Saving in time deserves a test on Claude Opus 5.6, because this model gets no warning ahead of the clearing, whereas Claude 5.5 and earlier models do. If the test shows that the agent doesn't preserve what it needs, name the tools that return those results in the `exclude_tools` option.